The database of a self-hosted Claude Managed Agents server is separate from the hosted service and holds nothing at first. There is no import for resources or past sessions. Create your agents, skills, vault credentials, and memory stores again on the server, then update their IDs in your client. To view these resources, open the console on your server, because they don't appear in the Claude Console.